**Defined unsafe categories: an advanced option for Claude content moderation**

A defined unsafe category is a moderation label that arrives in the prompt together with a written definition and phrases related to it. Anthropic presents this as an advanced strategy for improving content moderation with the Claude API in complex scenarios, one that goes further than standard prompt engineering techniques. The starting point is a prompt that only lists category names such as `Privacy` or `Self-Harm`. The defined version keeps those names and adds a statement of what each one covers, so Claude receives the label and its meaning together.